**Two consequences of the classification**

Classification as promptable or non-promptable settles two things for an offering on Claude Platform: which end customers (your own customers) you can serve, and how many user profiles you need. Promptable means open-ended instructions and output, and non-promptable means that one or both are reliably limited. Take Enterprise Frontier Safeguards (EFS) offered on Claude Platform. A coding assistant is promptable, so with EFS it could serve only eligible end customers. A fraud check is non-promptable, so with EFS it could serve other end customers too.